**Q: My impression is that the investment-banking plugin in Claude for Financial Services only makes marketing documents and stops once a deal is live. True?**

No. The investment-banking plugin in Anthropic's Claude for Financial Services repository covers deal execution as well as deal materials. Four skills handle it, each with a slash command:

- buyer-list (`/buyer-list`) covers the strategic and financial buyer universe.
- merger-model (`/merger-model`) performs accretion/dilution M&A analysis.
- process-letter (`/process-letter`) handles bid instructions and process correspondence.
- deal-tracker (`/deal-tracker`) tracks live deals, milestones and action items.

Execution here means supporting the process. The repository's agents do not execute transactions, and every output is staged for human sign-off.